Reversia uses Claude to handle parts of a Shopify store that localization often leaves unaddressed. These include metafields and metaobjects (structured store data), SEO title tags, meta descriptions, hreflang attributes (markers of a page's language versions), canonical URLs (a page's preferred address) and internal cross-language linking. Every URL is preserved, so shoppers get identical navigation in any language. At the time of Anthropic's case study, Reversia's primary translation model was Claude Sonnet 4.6.